**Which notes did that run change?**

After a test run, a QA engineer at a game studio finds that the bug-triage agent has remembered a wrong build number. She knows which run it was and wants only the edits from it.

On Amazon Bedrock, the beta List Memory Versions endpoint lists recorded changes in a Managed Agents memory store, and three query parameters narrow the list to an agent's writes:

- `session_id` returns only versions that an agent of that session wrote.
- `session_thread_id` returns only versions that the agent of that thread wrote.
- `tool_use_id` returns only the version appended by the tool call with that `agent.tool_use` event ID, if the call appended one.

She begins with the session:

```
GET /anthropic/v1/memory_stores/{memory_store_id}/memory_versions?session_id=sesn_011CZkZAtmR3yMPDzynEDxu7
```